So that large assignments finish faster, work that has already been delegated once can be divided again. Subagents, loops and workflows are the three means that Anthropic names for this second level of splitting, which is used when needed. The ability belongs to every thread, meaning each of the working sessions that a coordinator directs inside a redesigned Claude project in Claude Code.